For locating and retrieving content stored in Egnyte, an AI agent has two search tools, `search` and `advanced_search`, along with `fetch`, `get_file_content`, `list_filesystem_by_path` and `get_download_url`. These belong to a set of 24 tools in total, all named in the Claude marketplace listing for the Egnyte MCP server.